A colleague says the Claude Enterprise invitation never arrived, and an admin's tool submits the address again. While the first invite is still pending, the Admin API refuses the second request with a 400. It gives the same status if the person has already joined as a member. In both situations the error names what already exists, either the pending invite or the member. This is how `POST /v1/organizations/invites` treats a repeated address.